**If the ai-governance-legal triage comes back "conditional," I've been told you just get the label and have to work out the conditions yourself. True?**

No. For a CONDITIONAL result, the use-case-triage skill in the ai-governance-legal plugin (anthropics/claude-for-legal) produces a table of what is required before proceeding, with this header:

```
| Requirement | Owner | Done? |
```

Each row pairs a requirement with the person or team responsible and a checkbox. Below the table, the output gives a governance tier of Standard, Elevated or High, determined by the team's practice profile at `~/.claude/plugins/config/claude-for-legal/ai-governance-legal/CLAUDE.md`. It also gives an approval path, which names who needs to sign off for that tier.